**One turn of my threaded chat asks for a long report. Is raising `max_tokens` for just that request allowed?**

Yes. Messages API message threads (beta) sort request fields into three groups:

- **Create request only:** `system` and `tools`, along with any `cache_control` placed on them. Sending either on a continue request (any turn after the first), even as `null`, returns a 400.
- **Fixed for the thread:** fields such as `model`, `thinking` and `tool_choice` need identical values on every request, or you get a 400 `thread_fingerprint_mismatch`.
- **Free per turn:** `max_tokens`, `stop_sequences`, `stream`, `metadata` and `service_tier`, among others.

A field outside the first two groups may change from turn to turn. The one to treat separately is `fallbacks`, which is an edge case in threads.